**We've got a federation issuer set up in our Anthropic organization that we're done with, and I'd like to archive it. What's the call, and what credentials do I need?**

Use the Claude API's Archive Federation Issuer operation, a POST to the issuer's path with `/archive` added at the end:

```
POST /v1/organizations/federation_issuers/{federation_issuer_id}/archive
```

Keep the `/archive` suffix, since a POST to the same path without it is the update operation. For credentials, you need an OAuth access token with the `org:admin` scope. It can come from `ant auth login --scope org:admin` or from a workload identity federation rule. Admin API keys are not accepted on this endpoint.